**Q: I copied some text out of Claude Code and the paste had `U+` codes in it. Where did those come from?**

They stand for invisible characters in the text. Claude Code 2.1.353 (December 18, 2026) changed invisible characters to show as `U+` codes. The codes aren't limited to the screen, because text that you copy includes them as well, and that is how they ended up in your paste.

To turn the feature off, set:

```
CLAUDE_CODE_SHOW_HIDDEN_CHARACTERS=0
```

One exception applies: on third-party providers, Claude Code doesn't show invisible characters as `U+` codes, so someone on such a provider won't see what you saw.